# Troubleshooting: a saved session returns the preserved-thinking 400 on every request

**Applies to:** Claude API conversations that replay `thinking` blocks.

**Symptom.** A stored conversation is refused with a 400 each time it is sent.

**Cause.** The prefix check compares the conversation before a replayed thinking block with what the block's `signature` recorded. Here the edit has been saved into the session itself, so every request carries it. Resending the refused body does not help.

**Remedy in code.** Retry once with the beta header `thinking-binding-controls-2026-08-01` and `prefix_mismatch_behavior: "drop_block"` under `thinking.block_binding`. Save that choice with the session, so that all later requests send it, including those after a restart. Avoid repairing the session afresh on each request.

**Remedy by hand.** Edit the history yourself in three cases: the setting cannot be sent, thinking is off, or you removed a secret, personal data or injected text. In the last case `"drop_block"` would leave that thinking in the stored history.

- Normally, delete the block named in the error together with every later `thinking` and `redacted_thinking` block, and do not put them back.
- If the history has `role: "system"` messages, or two messages of the same role in a row, delete all `thinking` and `redacted_thinking` blocks.

**Afterwards.** Thinking produced from that point on remains valid provided nothing before it changes again. The session is usable, but the edit still needs to be found, or new sessions will run into it.

**If a library, proxy or gateway performs the recovery.** It should not conceal the 400. Code that catches the error, strips thinking and retries for its caller should log that it did so.